**Our nightly job calls the Claude Messages API against an OAuth MCP server. It ran fine for a while on a token we hardcoded. Shouldn't Anthropic's side have kept that fresh?**

No, token upkeep sits with your application. The MCP connector (the beta feature that links the Messages API to remote Model Context Protocol servers) accepts an access token through `authorization_token` in the server's `mcp_servers` definition, and getting and renewing that token is your job.

For a scheduled job, that means two steps in your own code. Complete the OAuth flow and hold a token before making the Messages API call, and refresh the token as needed so later runs send a valid one. The Authorization section of the MCP specification explains the OAuth flow in detail.